Order matters in a vulnerability scanner's agent loop. Its developer added progress updates (interim output from a running call) to Anthropic's sample Python loop for async tools on the Claude Messages API. She decides whether to skip an update the moment a held wait call wakes up, and the decision reads stale data.

A hold is the period when Claude has called only `wait` and the loop leaves that call unanswered. The check depends on this variable:

```python
last_results: dict[str, ToolResultBlockParam] = {}  # by tool_use id: the results in the last message while no response from Claude follows it
```

The loop stores a response only once each of its calls has a result. During a hold, the response isn't stored yet, so `last_results` still has the results from before it. She moves the skip decision to after `add_response`, the step that stores the response.